**Which tools in the HubSpot integration for Claude cover marketing emails and web pages? I'd like the exact names.**

There are four, as listed on the HubSpot page in the Claude marketplace. Marketing email has two tools, `manage_marketing_email` and `get_marketing_email_analytics`. Web content also has two, `manage_website_page` and `manage_landing_page`, so website pages and landing pages each get their own tool. These sit at the end of the integration's tool list, after the social media tools. The listing separately says the integration can analyze campaign performance across emails, landing pages and blog posts.